A laboratory director reading a draft trial protocol sees a blank under the prompt about lab standards. The author left it empty, assuming that silence was fine if the rule did not apply.

The clinical trial protocol template in the anthropics/healthcare clinical-trial-protocol skill expects a statement either way. In Section 8.2, Safety and Other Assessments, the item on specimen collection and laboratory evaluations says compliance with the Clinical Laboratory Improvement Amendments (CLIA) of 1988 should be addressed. If such compliance is not required, the protocol should include a brief discussion explaining why that is the case.

The director also points to a second prompt in the same item. The discussion should say whether any laboratory tests that will be used, such as diagnostics, are being developed concurrently or are commercially available. The author adds both statements.